Guests at a hotel message a concierge agent through a lobby kiosk. After the kiosk reconnects, a guest's waiting request never gets marked as picked up. The developer's merge code records the ID of every past event it downloads and discards matching IDs from the live feed.

That rule is too broad for Claude Managed Agents. A session's event history can include events that are still queued, recognizable by having no `processed_at` value. The live stream sends each one once it's processed, but if its ID is already in the seen set, deduplication throws that delivery away.

In the Python SDK, skip such events before recording anything:

```python
history = client.beta.sessions.events.list(session_id=session_id)
seen = set()
for ev in history:
    if not ev.processed_at:
        continue  # still queued: the stream sends it once it's processed
    seen.add(ev.id)
    yield ev
```

The queued request then arrives through the stream like any new event.